**Q: Which models give me a million tokens in regular chat? I'm on Max.**

Seven models have a 1M token context window when you chat with Claude on a paid plan, which covers Max as well as Pro, Ultra, Team and Enterprise:

- Claude Fable 5.2
- Claude Fable 5.1
- Claude Opus 5.5
- Claude Opus 5
- Claude Sonnet 5.5
- Claude Sonnet 5
- Claude Haiku 5.5

The context window is the amount of content, counted in tokens, that Claude can ingest in a conversation. These figures are for chat specifically, and the same model can have a different size elsewhere. Claude Haiku 5.5, for instance, has 1M tokens in chat but 500K tokens in Claude Cowork.